Deleting the old key is the third and final step when you replace an Admin API key, the key that manages and reports on a Claude Console or Claude Enterprise organization. Two things come before it. The new key must already be created, and your program must be switched to it with its calls succeeding. The same order holds for Console Admin API keys and for Enterprise Admin API keys.